**Q: Revenue figures for public companies are all over the internet. Why won't the comps skill in Anthropic's financial-services repo just let Claude google them?**

A: The comps-analysis skill in anthropics/financial-services tells Claude never to use web search as a primary data source for a comparable company analysis. Its reasoning is that web results can be outdated, inaccurate or unreliable for financial analysis, and that web search lacks the accuracy, audit trails and reliability that institutional-grade work requires. The skill contrasts this with MCP data sources, namely the S&P Kensho, FactSet and Daloopa MCPs, which it says provide verified, institutional-grade data with proper citations. When those MCPs are available, the skill tells Claude not to use web search.